**Why a tool handler can't ask for sign-in**

Anything an MCP tool handler returns leaves the server inside a `200` response, because the MCP SDK wraps it that way once the tool is running. A refusal written in the handler therefore never starts OAuth in Claude. For lazy authentication to work on a connector, the decision must be made earlier: in the HTTP handler, on the parsed JSON-RPC body, ahead of the SDK. Only there can the server fail the request with what Claude waits for, a `401 Unauthorized` status plus a `WWW-Authenticate` header.